Each time Amara, an executive assistant, tries to link a work app to Claude, the login step ends in an error. She has retried in the same browser window five times with three other Claude tabs open.

When authentication fails for a Claude connector, the link that gives Claude access to a service, there is an order to follow. First she disconnects the connector and connects it again, this time in a private window with her other Claude tabs closed. If it still fails, she opens the service's own settings, removes Claude's access there, and connects again. The block may also be on the service's side: its admin may need to turn on access, so Amara should ask that person if both attempts fail.